**Looking for a Bedrock walkthrough of Enterprise Frontier Safeguards**

*First week on this project. Anthropic's EFS pages about storage, keys and Safety Cases keep describing screens I don't have. We run on Amazon Bedrock. What should I be reading?*

Read AWS's setup guide for Enterprise Frontier Safeguards (EFS):

https://docs.aws.amazon.com/bedrock/latest/userguide/anthropic-efs-enterprise-data-controls.html

Those other pages in Anthropic's EFS guide describe the Claude Console, which explains the mismatch: on Amazon Bedrock, EFS is accessed and set up through AWS. The AWS guide handles the initial setup, and it is also the one to follow for storage, for keys, and for Safety Cases. EFS on Bedrock is in beta, so some controls and data retention can differ from Anthropic's description; AWS can give you the specifics.